**A Claude Code mod's `Image` inside tmux**

A mod's `Image` in Claude Code needs two lines in `~/.tmux.conf` when Claude Code runs inside tmux, one for `allow-passthrough` and one for `focus-events`:

```bash
set -g allow-passthrough on
set -g focus-events on
```

These two lines aren't sufficient alone, because the other requirements for drawing inside tmux also have to be met. After adding them, apply the file with `tmux source-file ~/.tmux.conf`, detach from tmux, attach again, and restart Claude Code.